After installing self-hosted Claude Managed Agents, you already have an environment to run sessions in. Its name follows the install method: Helm charts produce `default`, while the quickstart stack produces `compose-sandbox`. Teams that run workers of their own take the environment ID from the admin CLI's output instead. To see the name and ID of each environment on the server, run `ant beta:environments list` in the terminal that points at it.